**Loading a shared Claude Code plugin every time, without a marketplace**

*I'm tired of typing `--plugin-dir` on every launch. I thought the only permanent option was installing from a marketplace, and this plugin isn't in one.*

A marketplace isn't required for that. Move the plugin directory under `~/.claude/skills/`, keeping its `.claude-plugin/plugin.json` file with it. From then on, Claude Code loads the plugin at startup in every session, whereas `claude --plugin-dir ./deploy-helper` loads it for one session only.

There is one exception: this doesn't work if your administrator has blocked skills-directory plugins.

Keep in mind that a plugin shared with no marketplace gets no automatic updates. You're loading the copy you received, so a newer version means getting a fresh copy, for instance by pulling or downloading again if it's in a git repository.